**Q: When several supplier drafts in Claude for Manufacturing are blocked, some for the same reason and one for its own, how are the reasons laid out?**

The `supplier-quote-request` skill calls a blocked draft "held". A condition that holds every draft is stated once, in a notice above the drafts, for example: "Held, all three drafts: no contact email on file; no response date in the package."

Each draft then gets one short status line above its block, "Held: the shared conditions above", plus any condition belonging to that supplier alone, such as "and Example Plating is not confirmed approved for black oxide". Supplier-specific conditions appear only beside the drafts they affect, never in the shared notice. Moving a condition into the notice does not clear a draft: every held draft still says it is held.